An empty message declared ahead of the loop, plus a single line inside it, is how Go code rebuilds a streamed Claude reply. There is no `GetFinalMessage()` to call on a stream in the Claude API Go SDK, so the program creates a blank `anthropic.Message` first and merges each event into it with `message.Accumulate(stream.Current())`, stopping if that call reports an error.

```go
stream := client.Messages.NewStreaming(ctx, params)
defer stream.Close()
message := anthropic.Message{} // empty until events arrive
for stream.Next() {
    if err := message.Accumulate(stream.Current()); err != nil { log.Fatal(err) }
}
if err := stream.Err(); err != nil { log.Fatal(err) }
```